`CLAUDE_CODE_EMIT_STARTUP_TIMING=1` makes Claude Code attach a `startup_timing` object to the first `init` message. The object holds the duration of each startup phase. Two conditions apply: Claude Code must be v2.1.274 or later, and it must run through the Agent SDK or with `--print`, `--output-format stream-json`, and `--verbose`.

```bash
export CLAUDE_CODE_EMIT_STARTUP_TIMING=1
claude --print --output-format stream-json --verbose
```